**Comparing the two early text files in `earnings-preview-single`**

S&P Global's `earnings-preview-single` skill, found in the anthropics/financial-services repository, has Claude save research to `/tmp/earnings-preview/` while preparing a single-company earnings preview. Phases 1 and 2 each produce one text file.

| | `company-info.txt` | `transcript-extracts.txt` |
|---|---|---|
| Phase | 1, Company Profile & Setup | 2, Earnings Transcript Analysis |
| Timing | Immediately after the Phase 1 calls | While the transcript is still in context |
| Subject | The company and its next earnings date | The most recent completed earnings call |

The profile file is a flat list of seven fields. Market cap carries an as-of date, and the next quarter is copied exactly as the API returned it:

```
TICKER: [ticker]
COMPANY: [full name]
INDUSTRY: [industry]
MARKET_CAP: [value] (as of [date])
NEXT_EARNINGS_DATE: [date]
NEXT_EARNINGS_QUARTER: [Q# FY#### exactly as returned by API]
BUSINESS_DESCRIPTION: [2-3 sentence summary]
```

The transcript file is longer. Its header gives the call name, the `key_dev_id` that identifies the call, the call date and the fiscal quarter. Four quote slots come next. Each holds text copy-pasted without paraphrase, the speaker's name and title, and a context note, such as whether the words came from prepared remarks or Q&A.

Five more headings complete the transcript file:

```
=== GUIDANCE (quantitative only) ===
=== KEY DRIVERS ===
=== HEADWINDS & RISKS ===
=== ANALYST Q&A THEMES ===
=== SYNTHESIS: THEMES TO WATCH NEXT QUARTER ===
```

Guidance entries give a metric with the range or point estimate that management stated. Drivers come with a supporting data point, risks are quantified where a figure is available, and the Q&A entries capture what analysts pushed on.